An insurance-quote explainer has two deployments, and its maintainer expected to need two differently built clients: one that lets AWS send Claude requests wherever capacity is free, and one that keeps them in US regions. She went looking for a routing option on the client and found none.

On Amazon Bedrock's `bedrock-runtime` endpoint, the prefix on the model ID decides the routing. For Claude Opus 4.6, these two IDs name the same model:

```text
global.anthropic.claude-opus-4-6-v1   (global endpoint)
us.anthropic.claude-opus-4-6-v1       (US regional endpoint)
```

The global endpoint routes dynamically to regions with available capacity and has no pricing premium. A regional endpoint guarantees routing through its geography and costs 10 percent more on Claude 4.5 and later models outside AWS GovCloud. One configuration string per deployment is enough, provided the model offers that prefix and regional requests go to an AWS region the prefix covers.